A dotfiles repository followed a developer from his last project to a new one, a genealogy research helper. He completes `ant auth login` without trouble, yet his Claude API calls behave as though the browser sign-in never happened. His wrapper script also discards stderr.

He has hit the number one auth trap of the `ant` CLI. A stale `ANTHROPIC_API_KEY` or `ANTHROPIC_AUTH_TOKEN` exported in the shell overrides every profile, the saved login that `ant auth login` creates. The CLI says so in a note on stderr, which his wrapper was hiding, and `ant auth status` shows which source won.

Unsetting the variable lets the profile apply, while setting `ANTHROPIC_API_KEY=""` does not. From `ant` 2.17.0 there is one exception: a profile passed with `--profile` is not overridden.

```sh
ant --profile family-tree models list
```